**Finding a pixel's Y, U, V and RGB positions**

To convert a YUV420 frame one pixel at a time, code locates luminance at `y * width + x` and finds both chrominance values at the same halved index, `(y / 2) * (width / 2) + (x / 2)`. Output starts at the Y index times 3:

```cpp
int rgbIndex = yIndex * 3;
rgbBuffer[rgbIndex + 0] = (unsigned char)R;
rgbBuffer[rgbIndex + 1] = (unsigned char)G;
rgbBuffer[rgbIndex + 2] = (unsigned char)B;
```

Input bytes are `char` and get an `unsigned char` cast when read. The Zoom plugin's Linux Video SDK guide in Anthropic's knowledge-work-plugins repository does all this in `ConvertYUV420ToRGB`.